# How to make a design system the organization default in Claude Artifacts

On Claude Team and Enterprise plans, a design system captures colors, fonts, and components once so that Claude applies them to new decks and designs. The organization default is the one preselected when a user starts a new artifact. These steps are for an organization Owner or Primary Owner, because members with the User, Admin, or a custom role can't share a design system with everyone or change the default.

1. **See what is already shared.** Open Organization settings > Artifacts and look under Design systems. Every design system shared with the whole organization appears there with its owner and when it was last updated. Users see the same design systems when they start an artifact.
2. **Check for one that moved over.** Published design systems from standalone Claude Design that weren't private there arrive shared with everyone. If your organization's default moved, it became the Artifacts default too, unless you had already set one.
3. **Get access if someone else built it.** Ask the creator to invite you in the Share dialog at the highest access level. Without that invitation you can't share their design system with everyone.
4. **Share it with everyone in the organization.** This has to come first, since only a design system shared with everyone can be the default.
5. **Set it as the organization default.** An Owner or Primary Owner can also remove the default later.

Other members keep narrower rights. Any user with access to design systems can create one, share it with specific people, and delete their own. Deleting another person's design system that is shared with everyone is reserved for an Owner or Primary Owner.